Getting inputs to an agent and results back takes a few forms on Kubernetes and Docker Compose deployments of self-hosted Claude Managed Agents. Content kept in Git arrives through repositories attached to the session, and finished work leaves when the agent uploads it or runs `git push`. One more option covers both directions, attaching files to a session and downloading what the session outputs: the Files API.